An end user looking at a list of tools needs a label such as "Resource Finder", readable without any domain-specific vocabulary, while code needs an identifier such as `find_resource`. The Model Context Protocol (MCP) 2026-07-28 schema keeps these apart in each `Tool` definition. The human-friendly label for user interfaces goes in the optional `title` field. The programmatic identifier goes in `name`, which a client shows to people only as a fallback, when neither `title` nor `annotations.title` is present.